Code execution can print an address, tool search can return text containing one, and an MCP connector result can mention one, yet none of these makes the page retrievable on Claude Platform. All three are server-side tools whose output the web fetch tool does not accept as a URL origin. On the server side, its URL validation recognizes just two origins: earlier web search results and earlier web fetch results.